Role-based access controls, announced by Anthropic on April 9, 2026, let admins on Claude Enterprise organize users into groups and give each group a custom role. The role defines which Claude capabilities the group's members can use. Groups can be built manually or via SCIM, a standard for syncing users from the organization's identity provider. With this arrangement, an admin can turn Claude Cowork on for specific teams and adjust as adoption grows.